To stop a batch running in the Claude Message Batches API, a developer needs the batch's ID, a string such as `msgbatch_013Zva2CMHLNnXjNJJKqJ2EF`. That ID goes into the URL path between `/v1/messages/batches/` and `/cancel`, and the request is sent with the HTTP method POST. The slot that the ID fills is the path parameter `message_batch_id`, and the endpoint is named Cancel a Message Batch:

```
POST /v1/messages/batches/{message_batch_id}/cancel
```